**Q: I'm new to plugins. With the skills in Anthropic's Design plugin, I assume I have to type each skill's name to switch it on, like a command?**

No, skills work differently from commands. In the Design plugin from anthropics/knowledge-work-plugins, a skill is domain knowledge that Claude uses automatically when it is relevant. The workflows you invoke explicitly are the plugin's slash commands, such as `/critique` and `/handoff`.

The plugin includes six skills: `design-critique`, `design-system-management`, `ux-writing`, `accessibility-review`, `user-research` and `design-handoff`. Their names resemble the slash commands without matching them. For example, the command for UX copy is `/ux-copy` while the related skill is `ux-writing`, and the accessibility command is `/accessibility` while the skill is `accessibility-review`.